Nobody at a regional engineering firm can get into Claude this morning, including Samuel, the Primary Owner of its Team plan. The signing certificate in the company's login service expired overnight, and he can't reach the settings page to replace it.

This lockout occurs when **Require SSO** is turned on and the single sign-on credential, either a SAML certificate or an OpenID Connect client secret, has already expired. Every sign-in option routes through SSO, so no one in the Claude or Claude Console organization can sign in to update it.

Samuel needs to contact Anthropic Support from an Owner's or Primary Owner's email address. Support helps the organization regain access so that an Owner can update the credential. To avoid a repeat, he should note the expiry date of the certificate or client secret in the Identity Provider and rotate it ahead of time.